Should a bike-share app answer riders' questions with the quickest Claude model or a pricier one? The solo developer has been picking by gut feeling and changing her mind weekly. Riders wait at a dock for the reply, the budget is small, and the answers have to be right.

Those worries line up with the three factors to weigh when picking a Claude model: capabilities, speed and cost. Claude Platform's "Choosing the right model" guide explains how to weigh them, at https://platform.claude.com/docs/en/about-claude/models/choosing-a-model. The lineup shows the trade-off. Claude Sonnet 5.6 has Fast comparative latency at $2 input and $10 output per million tokens. Claude Opus 5.6 is Moderate at $4 / $20, and Claude Haiku 5.5 is Fastest, from $0.10 / $0.50. Actual latency depends on prompt length, output length and thinking effort.